A legal operations manager at an insurer reviews the team's gap list every Monday. He fears seeing an item marked late, and escalated, when the deadline came from a rule that might have been put on hold.

The policy-diff skill in the regulatory-legal plugin of Anthropic's claude-for-legal repository guards against this by passing its uncertainty along. The skill says that rule-status uncertainty travels downstream. When Claude could not confirm that a rule is in force and hands a resulting gap to the `gap-surfacer` skill, it is told to mark the item:

```
status_verified: false
```

The purpose of the marker is that the item never gets routed to an Overdue bucket on the strength of a published date alone. A printed date can mislead because final rules are frequently stayed, enjoined, delayed or rescinded after publication.